**Choosing a token for a Zoom app that joins meetings outside its account**

A Zoom Meeting SDK app that joins meetings outside its own account needs authorization beginning March 2, 2026, and there are three ways to supply it. For a bot, the recommended choice is the App Privilege Token (OBF), passed as `app_privilege_token`. A second route is the Zoom Access Key, known as the ZAK token, which goes in `userZAK`. Specific use cases can rely on the On Behalf Token through `onBehalfToken`. The list and the recommendation for bots come from the partner-built Zoom plugin's Meeting SDK Windows reference in anthropics/knowledge-work-plugins.